**Which date functions does the data-context-extractor sample skill list for Snowflake?**

Three appear in the Snowflake dialect notes of the example skill from `data-context-extractor`, in the `data` plugin of Anthropic's anthropics/knowledge-work-plugins repository:

```sql
DATE_TRUNC('MONTH', date_col)
DATEADD(DAY, -1, date_col)
DATEDIFF(DAY, start_date, end_date)
```

All three show up again in the sample queries for the fictional company ShopCo. The daily GMV (Gross Merchandise Value) query groups with `DATE_TRUNC('DAY', order_timestamp)` and limits rows using `DATEADD(DAY, -30, CURRENT_DATE())`. The cohort retention query computes months since a customer's first order with `DATEDIFF(MONTH, c.cohort_month, DATE_TRUNC('MONTH', o.order_timestamp))`. In these forms the `DATE_TRUNC` unit is quoted, while the `DATEADD` and `DATEDIFF` units are written without quotes.